**Runners started directly by the `spawn-runner` hook**

The `spawn-runner` hook is what the orchestrator runs when a Claude Code self-hosted environment needs an on-demand runner, the process that executes cloud sessions on your own infrastructure. If the hook starts a runner itself, that runner's sessions execute on the orchestrator host, and the orchestrator host holds the environment secret. Self-hosted environments are in public beta on Team and Enterprise plans.